**Code review: cURL headers for EFS customer-owned storage requests**

A colleague is scripting Admin API calls for customer-owned storage on Amazon S3, a feature of Enterprise Frontier Safeguards (EFS, in beta). The script defines a bash array of headers to pass to each cURL call:

```bash
HEADERS=(
  -H "authorization: Bearer $ANTHROPIC_AUTH_TOKEN"
  -H "anthropic-version: 2026-10-21"
)
```

**Comment 1: a header is missing.** With cURL, every one of these requests carries the beta header as well as the version header. The array should read:

```bash
HEADERS=(
  -H "authorization: Bearer $ANTHROPIC_AUTH_TOKEN"
  -H "anthropic-version: 2026-10-21"
  -H "anthropic-beta: efs-2026-10-01"
)
```

**Comment 2: the credential line is right.** The access token travels in the `authorization: Bearer` header, and reading it from `$ANTHROPIC_AUTH_TOKEN` works well. Make sure that the value is an `org:admin` token from an account with the admin role. Add handling for 401 errors too: the token is short-lived and has to be replaced when that error appears.

**Comment 3: keep log wording accurate.** When the script reports on an External Storage, call it a record. In this API the term means Anthropic's record of the bucket, while the bucket is a separate resource in our cloud account.

**Comment 4: moving off cURL changes the header work.** The `ant` CLI and Anthropic's SDKs send the credential and `anthropic-version` on their own, and they add the beta header on External Storage requests. Workspace requests that set `inference_data_privacy`, such as attach and detach, would still need `efs-2026-10-01` passed explicitly.